The Common Room signals guide, a reference file in the account-research skill of the Common Room plugin, covers trials and support tickets among its 1st-party product signals. It reads a trial start as active evaluation, which is time-sensitive and should be prioritized. A trial nearing expiry means that a decision point is approaching, and the guide calls for immediate action. Opened support tickets suggest potential friction and should be checked for patterns.